**Decision guide: handling an account question with the Common Room plugin**

**Does the account-research skill apply?** This skill, part of the partner-built Common Room plugin in Anthropic's knowledge-work-plugins repository on GitHub, applies to any account-level question. Typical phrasings include "research [company]", "pull up signals for [account]", "what's going on with [company]" and "who are we missing at [company]". The company doesn't need to be in the user's workspace already.

**Is the company missing from Common Room?** If so, Claude is instructed to look it up by domain in Prospector, which holds only companies outside the workspace, instead of stopping. When the user provided just a name, Claude asks for the domain.

**Is company context needed?** Company context means what the user's own company sells and who it sells to (its ICP). A plain lookup does not need it; a step about fit, ICP or positioning does. The order for obtaining it is:
- read `Me.company` for the name, domains and summary;
- if it is empty, look the company up as an Organization;
- then search the web;
- if neither helps, ask the user, once per session.

**Is the user asking about fit?** Request `about`, `employees`, `subIndustry`, `technologies` and `leadScores`.

**Is the user asking about signals?** Request `leadScores`, `researchResults`, `surgingTopics`, `recentNews` and `recentJobOpenings`.

**Is the user looking for people in a role, as in "Find engineers at this account"?** Query Contacts with `companyWebsite` `eq` the domain and add a `title` filter. People who are not in the workspace are found through `ProspectorContact`, using `companyDomain` and `title`.